Retrieval failure happens when the right information exists in the data model but an analytics agent doesn't find it. Anthropic's data team counters it by shrinking a million-field warehouse to a few dozen curated files before any query is written. A thin top-level router sends the agent to the semantic layer first, then to ~30 reference files covering the domain's tables, columns, joins and gotchas, loaded on demand. "How Anthropic enables self-service data analytics with Claude" (June 3, 2026) names this router the knowledge skill and recommends pairing it with a runbook skill.